When a new plugin's name collides with an existing one in the same marketplace, the existing plugin may be your own earlier upload or somebody else's work. Check first whether a previous attempt was stored, if one could have succeeded. The error may identify the plugin in `details.plugin_id`, and you should add a version there only when it is your intended target. If it is not, or no ID is given, pick a different manifest `name`. The Claude Enterprise Plugins API reports this collision on `POST /v1/organizations/plugins` as `409` `plugin_name_taken`.